**Q: Experienced dev, first Zoom bot. I assume I get a plain chatbot running first and add the meeting API calls only after the LLM pieces. Does the Zoom plugin agree?**

It does. The Zoom plugin's "AI-Powered Team Chat Bot with LLM Integration" use case, in anthropics/knowledge-work-plugins, recommends six steps in this order:

1. Build the basic chatbot.
2. Add LLM integration.
3. Implement intent parsing, which checks the language model's response for a requested action such as `create_meeting`.
4. Add REST API calls for meetings.
5. Test the end-to-end flow.
6. Deploy to production.

The basic chatbot comes first, and the REST API work for meetings follows both the LLM integration and intent parsing. End-to-end testing is the fifth step, directly before production deployment.